**Telling Anthropic where your S3 bucket will live**

Three details describe the bucket that will hold Sealed Safety Data under Enterprise Frontier Safeguards (in beta): the AWS account ID, the AWS region, and a name. The first two refer to the place where you'll create the bucket. The name has to differ from those of the buckets you already own. An Organization Admin supplies all three in the Claude Console after choosing **Amazon S3** as the provider, with the name going under **New bucket name**. These steps open the **Connect storage** dialog's flow.